Elena is drafting a letter for a tenant and wants to reuse a statute that appeared in her AI-assisted memo scaffold. She asks whether she can copy it straight across.

Not yet, according to the cite-verification notice in the output of the memo skill, from the legal-clinic plugin of Anthropic's claude-for-legal repository. The notice, headed "Cite verification — required before use", says that any framework rules, cases or statutes suggested in the memo were generated by an AI model and have not been verified. Before relying on a citation or including it in client work, the student must run it through Westlaw, CourtListener or the clinic's research platform, checking both accuracy and current good-law status. Unverified citations are to be flagged to the supervisor. Elena checks the statute first, and tells her supervisor about any citation she has not verified.